**Reading attachments and sign-in details from a managed mod**

Owen administers Claude Code for an architecture firm. He wants his company add-on to recognize when a prompt includes one of the firm's floor-plan images, and to show which account the session is using.

Claude Code 2.1.299 (October 14, 2026) added two APIs for mods, the add-ons that extend Claude Code through hooks. Both apply to mods installed by managed settings.

- `$.prompt.media` lets a mod's `prompt.submit` hook read the bytes of an image or document attached to the prompt.
- `$.session.identity()` reports how the session is signed in. It also gives the session's organization and email when the managed `forceLoginOrgUUID` setting lists that organization.

Owen therefore installs his mod through managed settings. To get the organization and email along with the sign-in method, he lists the firm's organization in managed `forceLoginOrgUUID`.